# The RTMS 5-Minute Preflight Runbook in the Zoom plugin

The partner-built Zoom plugin in the GitHub repository anthropics/knowledge-work-plugins is a Claude plugin for planning, building and debugging Zoom integrations. One of its files, `skills/rtms/RUNBOOK.md`, carries the title "RTMS 5-Minute Preflight Runbook". It is meant to be worked through before deep debugging begins, and its purpose is to catch the highest-frequency Zoom RTMS issues quickly.

The runbook opens by explaining its own status. The standard entrypoint for an agent skill is `SKILL.md`, which also serves as a navigation convention for larger skill docs. A runbook is a different kind of file: an operational convention that is recommended, but not a required skill file.

Its first check concerns architecture. The runbook describes RTMS as backend-first media ingestion, meaning that the media is taken in by a backend service. A frontend is optional, and where one exists it should consume what the backend puts out, over WebSocket, SSE or something similar. If an implementation assumes that RTMS works from the frontend alone, the runbook's instruction is to redesign it first.

The second check asks what sets processing in motion. Processing should start only after an RTMS lifecycle start event, and the runbook lists three:

- `meeting.rtms_started`
- `webinar.rtms_started`
- `session.rtms_started`

Stop events do the reverse and should deactivate the pipeline. Tying media handling to this lifecycle is what the runbook calls session gating. An integration that handles media before the lifecycle start event has arrived has its session gating wrong.